**Q: Setting up Workload Identity Federation for our MCP tunnel. What has to exist first, and which scope does the rule need?**

Programmatic access, the recommended way for an MCP tunnel stack on Claude Platform to authenticate to the Tunnels API, has three requirements. You need permission to manage federation rules, an OIDC (OpenID Connect) issuer that has been registered, and a federation rule carrying this scope:

```
workspace:manage_tunnels
```

With those in place, and Workload Identity Federation set up when the tunnel is created, the stack can mint short-lived API tokens from your identity provider, fetch the tunnel token and register a CA certificate by itself. MCP tunnels are a research preview on the Claude API.